`./scripts/gh.sh` is the script that the Claude Code Action issue triage example tells Claude to use to interact with GitHub. The prompt lists three uses of it. The `issue view` form displays the issue being triaged, the `search issues` form finds similar issues for a query, and `label list` shows which labels are available in the repository.

```text
Use ./scripts/gh.sh to interact with GitHub:
- `./scripts/gh.sh issue view [number]` to view the issue
- `./scripts/gh.sh search issues "query"` to find similar issues
- `./scripts/gh.sh label list` to see available labels
```